**Q: My worry with AI sales tools is generic output. I've heard the Common Room plugin for Claude bases its account plans and briefings on real account data. Is that right?**

Yes, that matches what the plugin's marketplace listing on claude.com claims. The Common Room plugin can create strategic account plans, build targeted prospect lists, and generate weekly briefings for every upcoming call. Its listing says all of these are grounded in real signal data, and it names the kinds: product usage, engagement, and intent signals. The stated purpose, in the listing's words, is that "every output reflects what's actually happening in your accounts." That description is the listing's own claim about how the plugin works.